In analyzing-financial-statements, a custom skill for Claude from Anthropic's claude-cookbooks repository, the leverage category and the efficiency category each contain three ratios. Leverage is covered by debt-to-equity, interest coverage and debt service coverage. Efficiency is covered by asset turnover, inventory turnover and receivables turnover. The skill both calculates these ratios from financial statement data and interprets them.